**Q: Our OAuth metadata URL redirects to another path, and the token endpoint has a query string. Will that work for grants from self-hosted Claude Managed Agents?**

Both need to change. An authorization server that accepts workload authorization grants serves RFC 8414 or OpenID Connect metadata with no redirect. The document must contain:

- the exact `issuer`
- the JWT bearer grant type (RFC 7523) in `grant_types_supported`
- a `token_endpoint` that uses `https` and has no query

One more rule applies to internal networks. When the token endpoint is on a private address, it must share the host of your issuer URL. Serve the metadata directly at its address and drop the query string from the endpoint.